A Claude Code plugin can stay at its old version, or stay uninstalled, because the operation that touched it was something other than a single-plugin install or update, such as a bulk install or a background auto-update. This applies when the plugin's marketplace entry sets a command to generate its download headers. In those operations both the command and the archive download are skipped. The entry field that holds the command is `headersHelper`.